**Will GitOps syncs break once the MCP tunnel setup token is gone?**

*Hi all, Argo CD newcomer here. Our Claude Enterprise MCP tunnel stack got its certificates through a setup token. I learned that setup runs on every full sync, so I figure the token has to stay around forever. Right?*

No. The setup component does run at each full sync unless `setup.skip` is `true` or you use your own server certificate. However, on the setup token path it makes no API call after its first successful run, so later syncs work without the token.

The condition is a successful first run. This answer covers certificates created through a setup token only. An install that uses your own CA follows different rules, including setting `setup.skip: true` after the first sync.